# Pull Request Description: Add Slide Generation to the Reporting Job

**What changes.** The nightly reporting job gains a Python step that asks Claude to build a presentation through the Messages API. The step uses an Agent Skill, which is an organized folder of instructions, scripts, and resources that extends what Claude can do. The Skill chosen here is `pptx`, one of Anthropic's pre-built Skills.

```python
client = anthropic.Anthropic()

response = client.messages.create(
    model="claude-opus-5-6",
    max_tokens=4096,
    container={
        "skills": [{"type": "anthropic", "skill_id": "pptx", "version": "latest"}]
    },
    messages=[
        {"role": "user", "content": "Create a presentation about renewable energy"}
    ],
    tools=[{"type": "code_execution_20250825", "name": "code_execution"}],
)
```

**Why the `tools` argument is in the diff.** Reviewers may wonder whether `container` alone would do. It would not. The Messages API delivers Skills through the code execution tool, and a Skill runs inside that tool's environment. Naming `pptx` under `container` selects the Skill, while the `code_execution_20250825` entry in `tools` supplies the place where it executes. Please keep both arguments together if this call is refactored into a shared helper.

**A constraint on future model changes.** The job currently sends `claude-opus-5-6`. Since every Skills request depends on code execution, anyone who edits the `model` value should pick from the models listed in the code execution tool's API support section.

**How to review.** Confirm three things in the call above: the `skills` list has the intended entry, the `tools` array contains code execution, and the model is one that the code execution tool supports. The renewable energy prompt is a placeholder that the job replaces with the night's report topic.